**Reduced context in contextual retrieval: a nine-chunk example**

The reduced-context strategy for contextual retrieval selects only some chunks of a large document to send to Claude alongside the target chunk. In a document split into nine chunks, contextualizing chunk 9 could use chunks 1 to 3 plus chunks 7 and 8, leaving out 4 to 6. The selection is meant to give Claude enough information about the document's structure and the target's immediate context without overwhelming the prompt.